A data engineer is asked to prepare her company's claims for a screening project. Before she pulls anything, she wants to know what shape the data must end up in and where that shape is written down.

For the fraud-detection skill in anthropics/healthcare, the answer is a single SQL file that defines the canonical schema:

```
${CLAUDE_PLUGIN_ROOT}/skills/fraud-detection/claims-schema.sql
```

It defines six tables: `claims`, `claim_lines`, `claim_dx`, `members`, `enrollment` and `inpatient_stays`. The skill's onboarding guide, LOAD-CLAIMS.md, calls this schema "the contract" and tells Claude to read the file first, before it looks for the payer's data or proposes any mapping. The engineer can open the same file to see the tables that her company's raw claims will be mapped into.